**`safeguards_storage` and `transcripts_storage`, with their Console names**

`inference_data_privacy.safeguards_storage` is the Admin API name for the Claude Console's **Sealed Safety Data storage**, and `inference_data_privacy.transcripts_storage` is the name for **Safety Case and Transcript storage**. These two workspace settings of Enterprise Frontier Safeguards (EFS, beta) decide where its data goes. Transcripts and Safety Cases aren't sealed, which lets your team read them. One Google Cloud Storage bucket can fill both roles when a single request names it twice, as in this Python example:

```python
import anthropic

client = anthropic.Anthropic()

workspace = client.beta.organization.workspaces.update(
    "wrkspc_01AbCdEfGhJkLmNpQrStUvWx",
    inference_data_privacy={
        "safeguards_storage": {
            "type": "external",
            "external_storage_id": "estrg_01SDCCSbTxrXDpWc1phhtcfK",
        },
        "transcripts_storage": {
            "type": "external",
            "external_storage_id": "estrg_01SDCCSbTxrXDpWc1phhtcfK",
        },
        "human_review": {"type": "disabled"},
    },
    betas=["efs-2026-10-01"],
)
```